Claude Build Day was a hackathon that Anthropic hosted in San Francisco in the week before June 15, 2026. Builders got together there to put their ideas to work using Claude Opus 4.8. Anthropic described it as its latest hackathon in the June 15 article that profiled the winners of the virtual Built with Opus 4.7 hackathon, and said it was still waiting to see what the Build Day participants had built.